A department head in Claude Enterprise may already hold the **Smart Reports delegated admin** permission through a role the organization built itself and still lack what is needed to run smart reports. The missing piece is a scope, the set of groups, departments, or cost centers assigned to that individual. An Owner, a Primary Owner, or a custom-role member with **Analytics** and **Identity & Access** permissions supplies it by adding the person and picking those values in **Manage access**.